**Q: My understanding is that `stream_voice_assistant_websocket.py` keeps track of earlier turns instead of treating every question as new. Correct? And what else is implemented in it?**

Correct: continuous conversation with context retention is one of four things the script implements. The ElevenLabs <> Claude cookbook in Anthropic's claude-cookbooks repository describes `stream_voice_assistant_websocket.py` as demonstrating production-ready implementations of these:

- Real-time microphone recording with sounddevice, a Python package for audio devices
- Continuous conversation with context retention
- WebSocket-based streaming for minimal latency
- A custom audio queue for seamless playback